**I'm new to SQL and not sure how much detail to give. What does Claude look for in my description when I use `/write-query` from the Data Analyst plugin?**

The first step of the `/write-query` skill, in Anthropic's Data Analyst plugin, tells Claude to parse your description for six things. Output columns are the fields the result should include. Filters are conditions that limit the data, such as time ranges, segments or statuses. Aggregations cover GROUP BY operations, counts, sums and averages. Joins come in when multiple tables must be combined. Ordering is how the results should be sorted. Limits are any top-N or sample requirement. In a request such as "Find the top 100 users by event count in the last 7 days," the last 7 days is a filter, the event count is an aggregation, and the top 100 is a limit.